**Q: I assumed that if I re-add a tool under an existing name mid-run, the old implementation still handles the call the model just made. Is that how the TypeScript tool runner works?**

It works the other way. In the Anthropic TypeScript SDK, when you pass a runnable tool (one with a `run` function, such as a `betaTool` or `betaZodTool`) to `BetaToolRunner.addTools()` and a runnable tool of the same name is already there, the new one replaces it straight away. A call the model has already made in the message you're handling runs the new tool.

A runnable tool added this way can be called from the request that carries its definition. `addTools()` depends on the `inline-tools-2026-09-15` beta, which you pass in `betas` yourself.